**Timeline: the release of auto mode in Claude Code**

**March 24, 2026: introduction.** Anthropic announced auto mode, a new permissions mode for Claude Code. A permissions mode governs whether Claude's actions need a person's approval. In auto mode Claude makes those permission decisions on the user's behalf, while safeguards monitor actions before they run. Anthropic presented it as a middle path and as a safer long-running alternative to `--dangerously-skip-permissions`, the flag that bypasses permission checks. The stated aim was to let people run longer tasks with fewer interruptions while taking on less risk than they would by skipping all permissions.

**March 24, 2026: initial availability.** On launch day auto mode was a research preview, and it was open to users on the Team plan. It worked with two models, Claude Sonnet 4.6 and Opus 4.6.

**The days after launch: planned rollout.** Anthropic said that the Enterprise plan and API users would receive auto mode in the coming days. Its note to administrators said the mode would soon be available to all Claude Code users on Enterprise, Team, and Claude API plans. The same note gave admins a way to switch it off for the CLI and the VS Code extension, by placing this entry in their managed settings:

```
"disableAutoMode": "disable"
```

**July 10, 2026: general availability.** An update to the announcement, dated July 10, 2026, stated that auto mode was generally available in Claude Code for all users.